A conversation started on a phone can be finished on the desktop or the web, provided the person is signed in, and their projects, memory, and preferences carry over between devices too. This is how syncing works in Anthropic's Claude apps. Local sessions are the part that remains on the device, a rule that applies to Claude Cowork.